Eligibility list matching, the step where a company on Claude Platform compares its customers ("end customers") with Anthropic's zero data retention (ZDR) eligibility list, works one legal entity at a time. Subsidiaries and government agencies each get their own check. Finding a parent on the list doesn't extend to related entities unless Anthropic confirms that in writing. For the domain comparison, use the company's primary domain and disregard personal email domains such as `gmail.com`.